Two friends both run apps on the Claude API. One builds a podcast show-notes generator and reports that a shorter prompt shaved a noticeable delay. The other, who makes a fitness-coaching app, wants to copy that number into a launch plan.

The number doesn't transfer. General expectations about a Claude API latency lever, such as "fewer uncached input tokens mean a faster first token," give the direction of the effect and say nothing of its size. How many seconds a change saves depends on the model, the workload, traffic load, time of day and the network, and the two apps can differ on every one of those.

The fitness developer can reasonably expect the change to point the same way, but has to time it on the coaching app's own requests. Until then, the plan can rank changes as largest, medium or small without quoting seconds.